**Q: I'm in-house. My understanding is that the written-consent skill in the claude-for-legal corporate-legal plugin won't ask me to pick a matter by default. Correct?**

Correct. The skill tells Claude to check `## Matter workspaces` in the practice-level CLAUDE.md. When `Enabled` is `✗`, which is the default for in-house users, it works from practice-level context and the matter machinery stays invisible. The question appears only when workspaces are enabled and no matter is active. In that case Claude is told to ask which matter the consent is for, and it offers two ways to answer. You can run the command below, or you can reply `practice-level`.

```
/corporate-legal:matter-workspace switch <slug>
```